**I deleted the disabled-thinking field. Anything else to touch?**

*This setting worked on Claude Opus 4.8, and I've removed it for Claude Fable 5.2:*

```text
thinking: {type: "disabled"}
```

Removing it was required. Claude Opus 4.8 accepts that setting, as does Claude Opus 5 at an effort level of `high` or lower, but Claude Fable 5.2 always runs adaptive thinking and answers the setting with a 400 error at any effort level. Three follow-ups remain:

- **Spend:** Choose a lower effort level where you want fewer tokens used. The default on Claude Fable 5.2 is `high`.
- **`max_tokens`:** Revisit the value, since it covers thinking plus response text.
- **Parsing:** Select content blocks by `type`. Reading `content[0].text` is unsafe because `thinking` blocks come first.